**What $0.05 per hour and 1,550 hours refer to on the Claude API**

An organization pays $0.05 USD per hour for each sandbox container only after it has used its monthly allowance of 1,550 free hours. For example, 1,650 hours in a month leaves 100 billable hours, or $5.00. The allowance belongs to the organization, and the rate counts per container. Both numbers describe the code execution tool when it runs without `web_search_20260209`, `web_fetch_20260209` or later versions in the request.